**Q: New to this, so sorry if it's basic. I saw that Anthropic's certificates are moving to something called P-384. Does my app have to do anything?**

Probably not. On December 18, 2026, Anthropic announced that the TLS certificates for the Claude API, Claude Console, and claude.ai were changing to P-384 keys, and said that most clients need no changes.

Two situations call for action:

- Your client or proxy uses TLS 1.2 without P-384. Enable TLS 1.3 (the recommended option) or P-384 now.
- You pin Anthropic's certificates. Check your pins.

Remember to look at any proxy between your app and the Claude API as well as the client itself.